**Detecting tool arguments that were cut short**

*Python SDK, Claude API, `eager_input_streaming: True`. A long file body in my tool call stopped partway, and I got an object back with no exception. How do I spot this?*

Check whether `stop_reason == "max_tokens"`. With eager input streaming, where a tool's input streams as it is generated, the server doesn't validate the input, and the Python SDK's tolerant parser returns a partial object when the input is truncated. The stop reason on the final message reveals it:

```python
response = stream.get_final_message()
if response.stop_reason == "max_tokens":
    raise RuntimeError("tool input may be truncated")
```

Malformed JSON is a separate case. It can also produce a silently truncated object, so validate the parsed input before running the tool as well.